# A conversation about turn capacity on self-hosted Claude Managed Agents

Two engineers are sizing a small self-hosted Claude Managed Agents server that uses `store.backend: postgres`.

**Ines:** I want fewer turns running at once, so I set `limits.max_active_sessions` to 8.

**Tom:** That setting applies only with `store.backend: memory`. There it caps the sessions that run a turn at once, with a default of `64` and no limit at `0`. On `postgres` you want `scheduler.max_concurrent_turns`, the most turns that one server runs at once.

**Ines:** What's its default?

**Tom:** `128`, and the minimum is `1`. Its environment variable is `CMA_SCHEDULER__MAX_CONCURRENT_TURNS`, and yours was `CMA_LIMITS__MAX_ACTIVE_SESSIONS`, but we'll edit the YAML settings file.

**Ines:** So a value of 8 means eight turns and nothing more?

**Tom:** Not quite. The server keeps extra slots that only subagent turns can use. Their number is a quarter of the value, with a floor of `4`. A quarter of 8 is 2, so the floor applies and you get 8 turns plus 4 subagent turns. At the default, it's 128 plus 32.

**Ines:** Do the agents of dynamic workflow runs share that limit?

**Tom:** They have a separate limit of the same size as the setting, so theirs would be 8 as well.

**Ines:** When a slot is free, how does the server find more work?

**Tom:** It looks in the database for waiting work, as often as `scheduler.claim_poll_interval` (`CMA_SCHEDULER__CLAIM_POLL_INTERVAL`) says. That's every `1s` by default, and you can't go below `50ms`. It's another setting that applies only with `postgres`.